Dr. Thomas Kelly, co-founder and CEO of Heidi, said in "The Claude Code guide for startups" (August 20, 2026): "For us, Claude Code solved the broken telephone problem." He described how an idea used to pass from its originator to a PM (product manager), then a designer, then an engineer, losing its essence on the way and taking weeks to ship. In his words, "Claude Code collapses that chain." The person who understands the problem can ship a PR (pull request) and bring in designers and engineers where their expertise matters.